**Sharing a screen, viewing a share and showing video: three Zoom Video SDK for Web patterns compared**

The Video SDK for Web guide in the partner-built Zoom plugin (in Anthropic's knowledge-work-plugins repository) shows several ways that visual content moves through a session. All of them use `stream`, the media stream obtained from the client after joining, and all follow the guide's statement that SDK operations are async and should be awaited. They differ in what triggers them.

| Task | Begin | End | Trigger |
|---|---|---|---|
| Share your own screen | `startShareScreen(canvas)` | `stopShareScreen()` | A direct call |
| View someone's share | `startShareView(canvas, payload.userId)` | `stopShareView()` | The `active-share-change` event |
| Show a participant's video | `attachVideo(userId, VideoQuality.Video_360P)` | `detachVideo(userId)` | An event listener |

Sending a share takes one awaited call with a canvas to begin and another to end:

```javascript
await stream.startShareScreen(canvas);
await stream.stopShareScreen();
```

Receiving a share is event-driven. The handler checks `payload.state`, starts the view when the state is `'Active'`, and stops it for any other state:

```javascript
client.on('active-share-change', async (payload) => {
  if (payload.state === 'Active') {
    await stream.startShareView(canvas, payload.userId);
  } else {
    await stream.stopShareView();
  }
});
```

Participant video resembles the receiving case, since the guide says that an app listens for events in order to render it. The output is handled differently, though. Both share-start methods are given a canvas, while `attachVideo()` returns an element:

```javascript
const element = await stream.attachVideo(userId, VideoQuality.Video_360P);
await stream.detachVideo(userId);
```